**What `recommended_model` in `stop_details` reveals**

`stop_details.recommended_model` appears on a Claude API refusal and names a model when the fallback model couldn't run because it was rate limited or overloaded. Fallback is the retry of a refused request on another model, and here that retry never ran. Rate limits and overload aren't the only reasons a fallback may not run. After reading the field, as in the Python below, retry on another model yourself if the category allows it.

```python
if response.stop_reason == "refusal":
    print(response.stop_details.recommended_model)
```